**A pairing session: configuring `fallbacks` entries for predictable cost**

Two engineers are adding server-side fallback to a report generator. The feature, in beta on the Claude API and Claude Models on Google Cloud (Anthropic managed), retries a refused request on another model.

**Mara:** We call `claude-opus-5`. Is it supported?

**Jonas:** It is. The feature supports `claude-opus-5`, `claude-opus-5-5`, `claude-opus-5-6`, `claude-sonnet-5-5`, `claude-sonnet-5-6`, `claude-fable-5`, `claude-fable-5-1`, `claude-fable-5-2`, `claude-mythos-5-1` and `claude-mythos-5-2`.

**Mara:** Finance wants to know which rates could show up.

**Jonas:** Then we name our fallback models in a list in the `fallbacks` field. An attempt costs whatever its own model costs, so the list tells us the possible prices before anything runs.

**Mara:** Any downside?

**Jonas:** We own the list from then on. Keeping it current is our work, so someone should be assigned to it.

**Mara:** Our reports can run long. Can we stop a fallback model from writing as much?

**Jonas:** Each entry in the list can carry its own limit. Setting `max_tokens` on the entry caps that attempt, and `output_config.effort` on the entry is the other way to limit what the fallback model writes.

**Mara:** We also use fast mode for some jobs.

**Jonas:** Any attempt that runs in fast mode is charged under fast mode pricing, and that includes a fallback attempt. If we'd rather have a given fallback at standard speed and standard prices, we set `speed` to `null` on its entry.

**Mara:** So each entry we name gets a `max_tokens` value or an effort setting, plus a decision about `speed`. I'll write that into the config ticket.